**Who is Claude's self-serve HIPAA setup meant to help, and what does it save them?**

Anthropic names three groups: healthcare providers, health plans, and data processors. According to Anthropic, these organizations can get started without waiting on a separate process. An eligible admin handles the setup directly, reviewing and accepting the Business Associate Agreement (BAA), downloading the implementation guide, and enabling the HIPAA configuration in one flow. That flow is offered in Claude Enterprise and the Claude Platform (API). Two limits apply: the configuration can't be turned off once enabled, and not every feature is covered, so Anthropic points customers to the lists in the Help Center and the API docs.